A newspaper's nightly Python job asks Claude to suggest headlines. The administrator has issued the job a key that belongs to a service account and covers the whole organization, and the developer wonders how a request says which of the organization's workspaces it is meant for.

With the Anthropic Python SDK, this is handled by a request header. When the API key is a personal or service account key scoped to the organization, the workspace ID has to be set in the `anthropic-workspace-id` header. The headline job's key meets that condition, so its requests carry the ID of the newsroom's workspace in `anthropic-workspace-id`. The same rule would apply if the developer used a personal key with organization scope.

API keys are not the only way to authenticate: Workload Identity Federation is another option.